**Writing speed note: always present, not billed**

The writing speed note is a short piece of text that the API adds to the system prompt for Claude Sonnet 5.6. It gives the model its approximate writing speed, which the model uses to make rough time estimates. Three properties matter to developers:

* It is added even to requests that send no system prompt.
* No request parameter turns it off.
* Its text isn't billed, but it counts toward the context window and toward any task budget.